**Which kinds of sessions belong in a sample for hunting preserved-thinking breaks?**

Pick the ones where a harness is likely to rewrite its history. Preserved thinking on the Claude API (Claude Sonnet 5.5 and later, for example) ties each `thinking` block to the system prompt, tools and messages before it, so changes to already-sent content lose the reasoning or fail the request.

Alongside ordinary conversations, include these three wherever your product has them:

- a conversation that runs long enough to trigger compaction or truncation;
- a conversation in which a plugin or tool connects mid-session;
- a conversation resumed from storage or after a restart.

Skip any category that your product lacks. An app with no plugins needs no plugin sample.